**Valid values for `ant --format`? And what's the default?**

The global `--format` flag of the Anthropic CLI (`ant`) accepts seven values: `auto`, `json`, `jsonl`, `yaml`, `pretty`, `raw` and `explore`. The default is `auto`, which prints indented JSON. `explore` is the odd one out, since it opens an interactive TUI (terminal user interface).

```sh
ant models list --format json
```

Two cautions apply. If you omit `--format` at a terminal, list and retrieve commands open `explore`, and so does `stream` before `ant` 2.17.0. For scripts that read lists or streams, choose `jsonl`, because the `yaml` form of that output changes in `ant` 2.17.0 to one YAML list.